`anthropic-efs-ingest` is an example of a fixed IAM role name in an Amazon S3 customer-owned storage setup for Enterprise Frontier Safeguards (EFS), which is in beta on Claude Platform. If a setup has fixed role names like this one and its bucket's default encryption key has changed, don't register the same bucket again. Create a new bucket with the setup file you get from Anthropic instead.